Over 80% of the information present in human expressions was being missed by traditional approaches. Anthropic's Hume AI case study attributes that finding to a researcher who pioneered using AI to understand human emotions while working on a Psychology PhD at Berkeley. The researcher was Alan Cowen, who later went on to found Hume AI.